An invoice-extraction service on Claude Mythos 5.2 returns its results in a fixed format, and new invoices arrive every 15 minutes or so. The developer heard that an empty replay request keeps a stored prompt warm cheaply, but it doesn't work for this service.

That technique is the prompt cache keep-alive: re-sending the previous request with `max_tokens: 0` before a 5-minute entry expires. On Claude Fable 5.2, Claude Fable 5.1 and their Mythos counterparts it is usually the cheaper way across 5-60 minute gaps. Two kinds of request can't be reshaped into one, however: those using structured outputs (`output_config.format`) and those inside a Message Batches request.

The invoice service uses structured outputs, so it should bridge its gaps with the 1-hour lifetime (TTL) and accept the 2× write price:

```json
"cache_control": {"type": "ephemeral", "ttl": "1h"}
```